**Is there any tracing support in Anthropic's Go library, and what triggers it?**

There is, through OpenTelemetry. The Anthropic Go SDK emits a span, which is the trace record of a single operation, for each request that it sends. The trigger is on your side: the application has to register an OpenTelemetry tracer provider, and the SDK's spans depend on that registration.

The granularity is one span per request sent, so a program that has registered a provider and calls `client.Messages.New()` gets a span for the request without creating it by hand. Getting those spans into your observability platform is a further step that belongs to your OpenTelemetry setup.